An in-house contracts attorney has firm habits: positions she always takes, people she sends hard questions to, a sense of which risks matter, and a preferred way of wording things. She is unsure how a new tool would learn any of that.

Claude's legal practice-area plugins handle it at the start. Anthropic offers 12 of these plugins, one per legal role, and each begins with a short setup interview. During the interview the plugin picks up four things from the user: the playbook, the escalation chain, the risk calibration and the house style. Those four line up with her standard positions, her route for hard questions, her view of risk and her drafting preferences. To prepare, she can have each of them ready to describe when the interview begins.